`organization_role` must be `admin` on the service account that automation uses for the Workload Identity Federation (WIF) endpoints of the Claude Admin API. A federation rule with `oauth_scope: org:admin` targets that service account. The rule itself has to be created in the Claude Console, once for each organization. Granting a workload organization-admin access is a deliberate human action, so CI cannot bootstrap it for itself.